Before her team connects its help desk to Claude, an operations manager wants a complete inventory of what the connection can do, so she can write a short guide for new hires. The help desk is Pylon, a customer support platform, and its Claude Marketplace listing supplies the inventory.

The Pylon integration for Claude provides ten tools:

```
create_issue
get_account
get_contact
get_issue
get_issue_messages
get_user
search_accounts
search_issues
update_account
update_issue
```

Sorted by the first word of each name, they come to one create tool, five get tools, two search tools, and two update tools. For her guide, that means seven of the ten names describe looking something up, while create_issue, update_account, and update_issue describe adding or changing a record.